**Do Fable and Mythos take the same `thinking` object as Opus?**

*Our team has only ever called Opus through the Claude API. I'm about to try Fable 5.1 and Mythos 5.2. Do those families need their own thinking syntax?*

They use the same shape as current Opus. The `thinking` parameter configures the reasoning a model does before it answers, and the right object depends on the model generation:

| Model | `thinking` value |
|---|---|
| Fable 5, 5.1, 5.2 | `{type: "adaptive"}` |
| Mythos 5, 5.1, 5.2 | `{type: "adaptive"}` |
| Opus 4.6 and later | `{type: "adaptive"}` |
| Sonnet 4.6 and later | `{type: "adaptive"}` |
| Older models | `{type: "enabled", budget_tokens: N}` |

If your Opus code targets 4.6 or later with adaptive thinking, that object carries over unchanged. If it targets an older Opus with `budget_tokens`, replace it with `{type: "adaptive"}` for Fable 5.1 and Mythos 5.2.